**I keep switching between Sentry and Claude when I'm chasing bugs. Is there something that hooks the two together?**

There is a Sentry connector in the Claude marketplace on claude.com, and its listing has an "Add to Claude" option. The listing's one-line summary is "Search, query, and debug errors intelligently." Its stated purpose is to give Claude access to Sentry context so that applications can be debugged faster. The listing names what that access covers, including Sentry Issue and Error details and project information.